# Claude for Financial Services Skills: An Introduction

Financial deliverables tend to follow a shape that a team already expects. A comps table, a discounted cash flow model and an earnings update each have a familiar layout, and rebuilding it takes hours away from analysis. Claude for Financial Services Skills carry that structure, leaving the professional's effort for the judgment calls. Each Skill gives Claude a targeted capability for a common analysis, research or document creation task.

There are six of them:

1. Comps analysis with public/private peers
2. Discounted Cash Flow (DCF) modeling
3. Initiating coverage research
4. Strip profile/business overview creation
5. Due diligence data pack creation
6. Earnings analysis

**Availability.** The six Skills are in research preview. Only Claude for Financial Services users who sign up on the waitlist can get them, and Anthropic reviews that list periodically to grant access. A customer on an Enterprise plan should contact its account manager for priority access.

**Where they run.** Skills execute in Claude's secure sandboxed computing environment, and they depend on a setting called "Create and edit files," also labeled "Code execution and file creation." On Enterprise plans the admin controls this setting for the whole organization. Individual Free, Pro, Max and Ultra accounts manage it in Settings.

**How they start.** Claude decides from the request whether a Skill is needed, so no explicit invocation is required. Asking Claude to "Create a DCF model for Company XYZ" brings in the DCF modeling Skill, and asking for "comps analysis for ABC Corp" brings in the comps analysis Skill. A user who wants a guarantee can name the Skill, for example by ending the prompt with "please use DCF skill."